An engineer at a bottling plant has been asked to catch misaligned labels with a camera. He knows the job has many stages, from organizing example pictures to running a trained model on new ones, and he would like an AI assistant's help across all of them.

The Roboflow plugin in the Claude marketplace claims that breadth. According to its listing, an AI agent connected to Roboflow gains Roboflow tools and skills and becomes a "computer vision expert". The listing names five things such an agent can do: manage datasets, train models, run inference, build workflows, and help build a computer vision pipeline with less friction. Inference means applying a trained model to new images.

These abilities depend on the connection, so the engineer first uses the listing's "Add to Claude" link. After that, each stage of his label project matches something the listing names.